Someone who has PDFs saved on their own computer and wants to read them, search them, complete and sign their forms, pull out text and data, or merge, split and compare them from within Claude Desktop can use a plugin built for that job. Its file operations run locally, and reading and searching happen in an interactive viewer. The Claude marketplace lists this plugin under the name PDF Tools.